Deleting an agent session from a self-hosted Claude Managed Agents server does not remove Claude's review of that session. The review remains stored in your own database afterward. This retention behavior belongs to risk detection, the feature that has Claude check sessions for risky agent behavior every day.